A hotel concierge chat passes conversation history between services through a message queue that clips long strings. Short exchanges succeed, and then a follow-up question to the Claude API fails with a 400 `invalid_request_error`:

```text
messages.{i}.content.{j}: Invalid `signature` in `thinking` block
```

A thinking block holds Claude's reasoning, as a summary or as no text, along with a signature. This error means that the signature was cut short, changed, or sent empty. Here the queue is cutting it short.

Store and forward the whole signature, with no length cap and no rewriting along the way. If the chat also streams replies, build the message with the SDK's helper so that the `signature_delta` event is kept. A block whose thinking text is empty is still valid when it has its signature, and it goes back like any other block.